# How to Check the Assembled Protocol Before Finalizing Step 5

In the anthropics/healthcare GitHub repository, the clinical-trial-protocol skill reaches its final assembly step in Step 5, which combines three section files into `waypoints/protocol_complete.md`. This is the only new file that the step creates, and it should contain the entire 12-section clinical trial protocol. The skill supplies a quality checklist to be verified before finalizing, grouped here by what is being inspected.

1. **Inspect the inputs.** Confirm that `waypoints/02_protocol_foundation.md`, `waypoints/03_protocol_intervention.md` and `waypoints/04_protocol_operations.md` all exist and can be read.

2. **Confirm the output.** Check that `protocol_complete.md` was created successfully.

3. **Measure it.** The checklist treats a file size of 500KB-2MB as typical and a length of about 5,000-15,000 lines as appropriate.

4. **Read its structure.** All 12 section headers must be present, from `# 1. STATEMENT OF COMPLIANCE` through `# 12. REFERENCES`, with no truncated content and nothing missing.

5. **Review the metadata.** Two JSON files record the workflow's progress, and Step 5 updates both. In `waypoints/02_protocol_metadata.json`, step 5 is marked complete and the final file path is added, with fields such as these:

```json
{
  "protocol_status": "complete",
  "final_protocol_file": "protocol_complete.md",
  "step_5_status": "completed"
}
```

   In `waypoints/intervention_metadata.json`, step 5 is also marked complete, and `"05-concatenate-protocol"` appears in the `completed_steps` list.

6. **Check the final summary.** The completion summary shown to the user should display all of its information.

The skill still labels the resulting protocol "1.0 Draft", and its disclaimer states that the protocol does not constitute official FDA or IRB determination or approval.